**My draft comment on a Claude API eval reads "The train split is wrong." Can you show me a better version?**

Recast it as an observation or suggestion with three parts: what you saw, why it might matter, and one concrete change. For example:

> Something worth looking at is the train split, which appears to be drawn from the lowest-scoring baseline cases. Cases selected that way can improve on re-run by chance alone, so train gains may not carry over to the held-out set. You might consider re-drawing the split at random.

Then stop and let the eval's owner decide. Openers such as "you might consider..." or "one thing that can cause trouble here is..." serve better than "this is wrong."